**Q: Do the threads in my Claude project get their own special GitHub handling, or is it the same as Claude Code in the cloud?**

It's the same mechanism. In Projects, which is in public beta on Pro, Max, Ultra, Team, and Enterprise plans, Claude starts a thread for each task you give it, and each cloud thread is backed by a Claude Code cloud session. The GitHub access options and the auto-fix on pull requests that belong to Claude Code in the cloud are therefore part of how those threads work.

The exception is a thread that you let Claude run on your own computer. That one isn't a cloud session.